Build is Stage 3 of Anthropic's "The AI-native SDLC playbook," a guide to running the software development lifecycle (SDLC) with Claude. The stage opens with this principle: "Nothing is implemented without an accepted plan. Institutional knowledge becomes files the agent reads, and the guardrails run as code rather than as habits." It follows Stage 2, Design, and its first play is Claude Code plan mode.